**"It's just a thread around the tool call, right?" Scoping an async tool loop for Claude**

*I'm estimating a ticket to move our slow test runner onto async tools with the Claude Messages API. My guess is one background thread and we're done. What am I missing?*

The thread covers one of four jobs. A complete loop runs the slow tool in the background. It answers wait calls, which are Claude's calls to the wait tool. It sends late results, meaning the final `tool_result` of a call that was first answered with `"status": "running"`. It also ends each call that it stops, for example when the loop exits after an error while tests are still running.

Budget for writing the loop yourself, because the SDK's tool runner doesn't support async tools. Confirm too that your model supports them.